Mei, a platform engineer, has been asked to let Claude read Vercel deployment logs in her company's channels. She starts looking for a Model Context Protocol (MCP) server address to paste in, while a colleague suggests that each person should just link Vercel in their own claude.ai account.

Neither approach describes the Vercel connector in Claude Tag. That connector calls Vercel's HTTP API. It is not an MCP server, and it is not a member's personal claude.ai connector. What Mei needs is an access token from Vercel. She goes to Organization settings > Claude Tag > Claude's connectors, clicks Add, selects Vercel, and supplies the token, with Allowed websites preset to `api.vercel.com`. To let Claude know how to call that API, she also adds the Vercel plugin from Anthropic's plugin marketplace on the Skills and plugins tab.